Sending `disabled` as the thinking type, `thinking: {"type": "disabled"}`, has a model-specific result among the four Claude models whose adaptive thinking is on by default in the Messages API.

| Model | Result of `disabled` |
| --- | --- |
| Claude Sonnet 5 (`claude-sonnet-5`) | Turns thinking off |
| Claude Haiku 5.5 (`claude-haiku-5-5`) | Turns thinking off, sent at `high` effort or below |
| Claude Opus 5 (`claude-opus-5`) | Turns thinking off, sent at `high` effort or below |
| Claude Sonnet 5.5 (`claude-sonnet-5-5`) | 400 error |

Effort is the thinking-depth level set as `effort` in `output_config`.